**Q: I run Bing ads for a small shop. Is there anything in the Claude marketplace that can look over my campaigns?**

Yes. Microsoft Ads Optimizer is a plugin in the Claude marketplace, made by Automations.app, for Microsoft Advertising (Bing Ads). According to its listing, it does four things: it audits campaigns, finds search-term waste, validates UET (Universal Event Tracking) and conversion tracking, and drafts improvements to pay-per-click (PPC) advertising. Those drafted improvements cover three campaign types: Search, Shopping and Performance Max.